**I read that a self-hosted Claude Managed Agents server reserves a quarter of its turn slots for subagents. So of the default 128, only 96 are left for everything else?**

No, the subagent slots are added on top of the setting. On a server with `store.backend: postgres`, `scheduler.max_concurrent_turns` is the most turns that the server runs at once, and the server keeps extra slots for subagent turns alone. The number of extras is a quarter of the setting, and never fewer than `4`.

| `scheduler.max_concurrent_turns` | Extra subagent slots |
| --- | --- |
| `128` (default) | 32 |
| `64` | 16 |
| `12` | 4 |

At the default, one server can run 128 turns plus 32 subagent turns. In the last row, a quarter would be 3, so the floor of `4` applies.